A `betaZodTool` definition is an object with four fields. This beta helper of the Anthropic TypeScript SDK reads the tool's identifier from `name`, the Zod schema of its input from `inputSchema`, a statement of what the tool does from `description`, and the function to execute from `run`. The `run` function receives the input and returns the result. Here is a weather tool for the Claude API with all four:

```typescript
import { betaZodTool } from "@anthropic-ai/sdk/helpers/beta/zod";
import { z } from "zod";

const weatherTool = betaZodTool({
  name: "get_weather",
  inputSchema: z.object({
    location: z.string()
  }),
  description: "Get the current weather in a given location",
  run: (input) => {
    return `The weather in ${input.location} is foggy and 60°F`;
  }
});
```